On a smart-home voice agent, the prompt and tool descriptions belong to one developer, while the loop code that calls tools belongs to another team. The developer wants automated tuning to stay on her side of that line.

Before any round runs, the `/claude-api hillclimb` workflow asks which part of the Claude app to iterate on, and the answer defines what gets edited each round. The examples it offers are the system prompt; a specific skill or instruction file that the agent reads; tool descriptions; model choice or API parameters (`effort`, `thinking`, `max_tokens`); the agent loop or harness code; or all of these, whatever moves the target.

It also asks what is off-limits. She puts the system prompt and tool descriptions in scope and declares the agent loop off-limits. That list is a hard constraint: the loop code stays untouched even when changing it looks likely to help.